Preserved thinking rules determine when the Claude API drops a thinking block after a model switch or an edit to the conversation history. These drops come in addition to whatever the model's own retention default does. A drop has a prompt caching cost: cached messages miss from the dropped block on, while the cached tools and system prompt are kept.